An inventory bot for a chain of hardware stores runs a loop that answers every tool-like block in Claude's response with a result. It worked until the team let Claude look up its own tools from a large catalog. Now the second request is rejected.

The catalog lookup is the Claude API's tool search tool, which runs on Anthropic's servers. Claude's call to it appears as a `server_tool_use` block with an ID such as `srvtoolu_01ABC123`. The application must never return a `tool_result` for that `srvtoolu_...` ID, and the API rejects a request that does.

The loop should respond only to `tool_use` blocks, which are Claude's calls to the tools it discovered, such as `check_stock` with ID `toolu_01XYZ789`. The application runs that tool and returns a `tool_result` as in standard tool use. The search call and its `tool_search_tool_result` block go back in the history unchanged.